An IT administrator at a design agency, Felipe, wants his Rust offboarding script to find a departing colleague among the people in the company's Anthropic organization and take that person out.

The Anthropic Rust SDK exposes organization users at `client.organization().users()`. Felipe begins with `list(UserListParams)`, which sends `GET /v1/organizations/users` and returns `Page<OrganizationUser>` when awaited. To look at one person he uses `retrieve(UserRetrieveParams)`, a `GET /v1/organizations/users/{user_id}`, and to change that record he uses `update(UserUpdateParams)`, a `POST /v1/organizations/users/{user_id}`. Both return `OrganizationUser`. The offboarding step is `remove(UserRemoveParams)`, which sends `DELETE /v1/organizations/users/{user_id}` and returns `UserRemoveResponse`.

If Felipe later extends the script to new hires, he will find that `users()` has no `create` method. It offers only `retrieve`, `update`, `list` and `remove`.